**Q: When did fetching Claude Code and Cowork transcripts stop being a beta feature? I need the date for our internal wiki.**

August 26, 2026. On that day the Compliance API session endpoints, which are used to retrieve session transcripts, came out of beta for Cowork sessions and Claude Code sessions. Name those two products on the wiki page, because the status did not extend to every kind of session. The same release added Claude Science and Claude for Microsoft 365 transcripts to the Compliance API's local session endpoints, and those two arrived in beta for Claude Enterprise organizations.